**I'm new to this and saw "spend request" in the tool names for the Shop plugin for Claude. How many of those tools are there, and what are they called?**

There are five. The Shop plugin for Claude, which is listed on the Claude marketplace for finding and buying products, includes these tools with "spend_request" in their names:

- `create_spend_request`
- `get_spend_request`
- `update_spend_request`
- `cancel_spend_request`
- `complete_spend_request`

The verbs in those names are create, get, update, cancel and complete. Spend requests are the largest group in the Shop plugin's tool list, ahead of the four checkout tools and three cart tools. They are also the only group with a cancel tool, `cancel_spend_request`.